Farid's Go application answers questions for a municipal library. Its tools look up catalogue entries and retrieve documents, and his code flattens everything into one long string before handing it to Claude. He would rather pass lookups and documents in their own forms.

The Anthropic Go SDK (anthropic-sdk-go) has dedicated support for both. Search result content blocks, a content type for carrying search results, were added in version 1.5.0 (2025-07-03) and appeared again as a feature of version 1.8.0 (2025-08-08). Support for documents in tool results came in version 1.11.0 (2025-09-05).

For Farid, catalogue lookups map to search result content blocks, and a version of 1.8.0 or later includes both releases that touched them. Returning a document from a tool needs 1.11.0, so upgrading to that version or later serves both parts of his application.